**Q: A Claude Code plugin I updated now depends on something I haven't installed. I assume I need to track that down by hand before running `/reload-plugins`?**

Not if Claude Code can resolve the dependency. When a reloaded plugin is missing such a dependency, Claude Code installs it during `/reload-plugins`, the command that applies pending plugin changes to the running session. If the reload applies, the summary line includes `(+ N dependencies: <names>) resolved`, which tells you how many were added and which ones.

Two outcomes need another step: Claude Code doesn't apply the reload, or the summary shows `installed but not applied`. In either case, run:

```text
/reload-plugins --force
```

The `--force` flag applies the reload even when it would invalidate the prompt cache.